**Keeping every block of a tool response**

A developer who saves only the readable text of Claude's reply loses part of the message when a tool is involved. With the Claude API, a reply that calls a tool (one of the developer's functions) typically has a tool use block next to its text block, and both have to be kept. The reason is that Claude retains nothing of the exchange from one API call to the next. The record that carries the context forward is the conversation history, which the application maintains itself, including the full content structure of tool responses.